Missing prices cause gaps in fiat checks, which is why the tres-report-analyzer playbook in the TRES Finance plugin for Claude Code has Claude count the rows marked False under Has Price?. The same pass covers non-zero Slippage (T) and Slippage ($), reported as a count and a total, and a search for wallets, platforms or assets that keep turning up in failures. These steps apply to the raw_data tab of the Ledger Reconciliation report, when the export includes that tab.